Memory from a direct message (DM) in Claude Tag stays separate from the rest of the workspace. What Claude learns in your DM is kept to that DM and is available only to you. Claude also has notes that it shares across the workspace, and material from a DM is never added to those shared notes.